Amazon Bedrock received Claude API version `2026-10-21` for part of its model range: Claude 4.7 and later models. An API version is the dated identifier that determines which version of the Claude API a request uses. For Claude models earlier than 4.7 on Bedrock, `2026-10-21` was not made available, and applications calling those models keep the API version they already use.